**Silencing Anthropic SDK spans when another library traces the SDK**

When a different library is already tracing the Anthropic SDK, you can switch off the SDK's own OpenTelemetry spans, which are otherwise on. From the environment, use:

```bash
ANTHROPIC_OPEN_TELEMETRY=false
```

To do it for a single client in code, Python passes `Anthropic(open_telemetry=False)`, Go passes `option.WithoutOpenTelemetry()` and Rust calls `.open_telemetry(false)`. C# spells the option `OpenTelemetry`, while TypeScript, Java and PHP spell it `openTelemetry`.